Structured outputs carry schema complexity limits that vary by model, and Claude Fable 5.2's are tighter than those of Claude Opus 5.6. Strict tools are one example: Claude Fable 5.2 allows 20, while Claude Opus 5.6 allows 256. Exceeding a limit results in a 400 error. Before migrating from `claude-opus-5-6` to `claude-fable-5-2`, compare your requests with the lower limits.